**Editing exercise: fix the errors in an internal Claude Platform newsletter**

Each quoted line from a draft newsletter about May 2026 contains one mistake. The correction follows it.

> "Tool outputs over 100k tokens are saved to a file in Claude Managed Agents."

The unit is wrong. The limit introduced on May 19, 2026 was 100k characters, which is about 25k tokens. Anything larger from `agent_toolset` or MCP tools was spilled to a sandbox file automatically, and the model saw a truncated preview and the path for reading the rest.

> "Only webhooks came to Claude Platform on AWS on May 29."

Three Claude Managed Agents features arrived there on May 29, 2026: webhooks, multiagent orchestration and self-hosted sandboxes. New IAM actions and the `AnthropicSelfHostedEnvironmentAccess` managed policy accompanied them.

> "Effort defaults to `high` for Claude Opus 4.8 in Claude Code but not on the API."

As of May 28, 2026, `high` was the default effort for Claude Opus 4.8 on all surfaces, the Messages API included.

> "All Claude Code users now default to fast mode, and Workflows are generally available."

The May 28, 2026 default of fast mode on Claude Opus 4.8 applied to Max plan users. Workflows, for defining and running multistep agentic plans, were a research preview. The same release extended Auto mode to more users for long-running tasks.

> "The web fetch tool gained better SEC data."

The May 18, 2026 improvement belonged to the web search tool. It returned richer SEC filing data, which made it easier to tie due-diligence workflows, earnings analysis and financial research agents to primary sources with citations.